**Pyright LSP: key features**

Pyright LSP brings Microsoft's Python type checker, Pyright, into Claude Code. Its Claude marketplace listing names four key features:

- static type analysis without runtime execution
- real-time type error detection and reporting
- code diagnostics and quality feedback
- type inference for unannotated code

The first means that Python code is analyzed without being run. The last covers code that carries no type annotations, whose types are inferred.